**I want tab-style labels with number shortcuts in my Claude Code mod, but my buttons come out with square brackets. Can I lose those?**

Yes, add `plain: true`. `Button` is a control that works everywhere and runs your `onPress` callback when the user presses it. In the terminal an ordinary one has brackets, while a plain one drops them and shows its hotkey:

```javascript
Button({ key: 'more', label: 'Add one', onPress: addOne })
Button({ key: 'tab-one', label: 'One', hotkey: '1', plain: true, onPress: showTabOne })
```

```text
[ Add one ]
1: One
```

Get `Button` from `$.ui.resolve(e)` inside your `ui.render` hook. Two plain buttons placed in a row make a pair of tabs, with your mod tracking which one is active.